A freelance consultant, Ilse, is writing an inventory of what a client's team would get by connecting Claude to their ad tracker. Reading through the tool names for the Voluum plugin in the Claude marketplace, she notices a group that shares a pattern and wants to record it accurately.

Six tools start with `any_` and end with `_created`:

```
any_affiliate_network_created
any_campaign_created
any_flow_created
any_lander_created
any_offer_created
any_traffic_source_created
```

The middle of each name is a Voluum object type: affiliate network, campaign, flow, lander, offer and traffic source. The same six types appear in the plugin's archive tools, such as `archive_flows` and `archive_landers`. Ilse should list the `any_..._created` group apart from the tools that begin with `create_`, such as `create_campaign`, since the plugin lists them as different tools. Voluum itself is a performance-marketing tracking and analytics platform.